**Thread events and advisor output**

Thread events on a session's event stream are how Claude Managed Agents delivers an advisor's advice. The advisor there is a second model, enabled through the `advisor` member of the agent's `multiagent` block. A Managed Agents session does not deliver the advice as `advisor_tool_result` blocks. Those blocks belong to the beta advisor tool used with `client.beta.messages.create(...)`, where they appear in `response.content`. An application that wants to observe advice in a session reads the event stream.